**Cutting hidden token use on Claude Opus 5.6**

A short visible answer from Claude Opus 5.6 can account for only part of the output tokens billed and only part of the `max_tokens` allowance consumed. The rest is thinking, which counts on both measures whether or not its text comes back. An empty `thinking` block therefore doesn't mean the thinking was free. To reduce the amount, choose a lower `effort` value in `output_config` on the Messages API request, for example `"low"` instead of the default `"medium"`.